**Decision guide: does Token Efficiency Audit cover the problem at hand?**

Token Efficiency Audit, a plugin listed in the Claude marketplace, can be checked against a given need with three questions. The answers rest on the claims in its marketplace listing.

**1. Where are the tokens being used?** Tokens are the units of text that a model takes in and produces. The plugin's stated reach is token usage in skills, in scheduled tasks, in plugins and in MCP (Model Context Protocol) connectors. Usage in any of these four falls within what it audits and optimizes.

**2. What kind of inefficiency is suspected?** The listing names three things that the audit identifies:

- Input/output token waste, meaning waste in what is sent to Claude or in what Claude returns.
- Context-window inefficiency, where the context window is the text that a model can consider at one time.
- Low cache-hit rates, where a cache hit is a reuse of content that was already cached.

Beyond these findings, the audit is said to surface 11 standard optimization patterns.

**3. Which component does that work?** The plugin includes `token-efficiency-audit` and `token-efficiency-expert`. The findings above belong to the first, which is described as running a comprehensive token-efficiency audit on Claude usage patterns. For `token-efficiency-expert`, the listing shows the name alone, with no description beside it.